Expecting an "append" call, a developer at a pet insurance startup prepares to send just `acme/web` so that Claude can also edit the website from Slack. That request would leave `acme/web` as the only writable entry.

Updates to a Claude Tag Bundle's repositories replace whole lists. A Bundle grants Claude GitHub access wherever it is attached in Slack, and it holds a write access list and a read-only list. In the Claude Tag API (beta, Claude Enterprise organizations only), each list sent overwrites the stored one, and an unsent list is kept. The write list currently holds `acme-labs/*` and `acme/api`, so the Python SDK call repeats both:

```python
import anthropic

client = anthropic.Anthropic()

result = client.beta.organization.claude_tag.bundles.repositories.update(
    "capp_011CZkZjLP1cWxj5EtMmdgbq",
    repositories=["acme-labs/*", "acme/api", "acme/web"],
)
```

Because the call omits `read_only_repositories`, the read-only list stays as it was.